Pruning at natural boundaries is a client-side technique that works on Claude models that do not run the preserved-thinking check. When a work phase completes, the Claude API client collapses that phase's bulky tool results to one-line extracts. Between prunes the message array should stay byte-identical. Handled that way, each prune causes a single cold miss in the prompt cache instead of a new miss on every turn.